**Q: I clicked Export on claude.ai. Where does the file show up, and can I leave it until next week?**

It arrives by email: claude.ai sends you a download link once your data export is ready. Don't leave it until next week, because the link expires after 24 hours.

The message is titled "Your data is ready for download" and has a **Download data** button. Download the `.zip` file within the 24 hours, or all of the `.zip` files if the export came as several. To bring that history into Claude Desktop on third-party (3P), click **Choose file…** in step 1 of the import wizard and select what you downloaded.